Before a sprint starts, Tomasz has to pin dependencies for two services, one in TypeScript and one in Python. Both should accept receipts that people hand to Claude. He would rather not guess which package releases behave correctly.

Receiving those receipts means file uploads through the experimental MCP extension `io.modelcontextprotocol/files`, and Anthropic names the versions that its upload samples were run with. The TypeScript sample ran on `@modelcontextprotocol/server` 2.4.0, served with `createMcpHandler`. The Python sample ran on `mcp` 2.3.0. Both use the SDK's low-level `Server`.

If his TypeScript service began from the MCP quickstart for Claude, Tomasz should check its package: `@modelcontextprotocol/sdk` 1.32.2, which the quickstart uses, supports neither uploads nor downloads. Whatever he picks must support MCP revision 2026-07-28, and the extension can still change in breaking ways.